**Q: Can `/matter-intake` draft a conflict waiver for me?**

No, writing the waiver is outside the skill. The `/matter-intake` skill in the litigation-legal plugin of claude-for-legal has a conflicts status called `waived`, one of four alongside `cleared`, `pending` and `not-run`. It treats `waived` as rare, and it requires a conflict-waiver rationale when that status is used. Its job at that point is limited to record-keeping about a waiver produced elsewhere. It captures three things: that a waiver exists, who signed it, and where it lives.